Some Claude API features keep a small, documented amount of technical data while storing neither prompts nor Claude's outputs. Cache diagnostics, for instance, briefly retains a fingerprint of cryptographic hashes and token-count estimates for comparison against the next request. An organization with legacy zero data retention (Legacy ZDR) is able to use features of this kind, and their ZDR eligibility is labeled "Yes (qualified)".